A technology journalist, Camille, is writing about how developer tools find uses their makers did not plan. She wants to know whether Anthropic's kit for building agents was designed as a general framework from the start.

According to the Claude Agent SDK README in anthropics/claude-cookbooks, it was not. The README says the SDK was originally an internal tool, built by Anthropic engineers to accelerate development workflows, and that its public release revealed unexpected potential. In its account, the SDK "had inadvertently become an effective agent-building framework."

The reason it gives is architectural. The SDK's architecture was designed to handle software development complexity, and that design proved remarkably well suited to general-purpose agent creation. Camille can attribute this history to the README, which also reports that developers began using the SDK for tasks far beyond coding after its release.